`aws sts get-caller-identity` and `aws iam get-outbound-web-identity-federation-info` are AWS CLI checks for a Claude Platform on AWS setup. The `sts` command confirms that the AWS credentials used for SigV4 (Signature Version 4) request signing work. The `iam` command verifies outbound web identity federation, the STS capability that the gateway needs, and retrieves the account's issuer URL.

```bash
aws sts get-caller-identity
aws iam get-outbound-web-identity-federation-info
```